**Q: Building a role manager for Zoom Contact Center. I assumed duplicating a role and stripping its privileges would each need a special scope. True?**

Neither has a scope of its own. In the granular OAuth scopes reference of the Zoom plugin for Claude, a partner-built plugin in Anthropic's knowledge-work-plugins repository, Duplicate a role shares `contact_center:write:role:admin` with Create a role. Delete role privileges shares `contact_center:delete:role:admin` with Delete a role.

The other role endpoints map as follows: Get a role uses `contact_center:read:role:admin`, Update a role uses `contact_center:update:role:admin`, and List roles uses `contact_center:read:list_roles:admin`. Fetching one role and listing all roles therefore have different read scopes, on the `role` and `list_roles` resources.